**Session walkthrough: editing skills while Claude Code is running**

Marco starts Claude Code in his project with a shared tools directory added through `--add-dir`. He isn't in bare mode, so Claude Code is watching his skill directories: `~/.claude/skills/`, the project `.claude/skills/`, and the `.claude/skills/` inside the added directory.

His first concern is the project's `deploy` skill, which he wants to keep while preventing Claude from starting it by itself. He adds a line to the frontmatter of `.claude/skills/deploy/SKILL.md`:

```yaml
---
name: deploy
description: Deploy the application to production
disable-model-invocation: true
---
```

The edit is `SKILL.md` text, which live change detection covers, so the session picks it up without a restart. Had he preferred to leave the file unchanged, a `skillOverrides` entry of `"deploy": "user-invocable-only"` would have served the same purpose.

Next he creates an `api-conventions` skill in the added directory. It doesn't appear, so he runs the command meant for that case:

```
/reload-skills
```

The last task involves a skill folder that is also a plugin. Marco edits its `SKILL.md`, changes a file in `agents/`, and updates `.mcp.json`. Only the first of these is detected live, and the other two take effect after he runs:

```
/reload-plugins
```

Changes to `output-styles/` would require the same command. So would changes to `hooks/`, apart from a mod's module file when it reloads on its own.